**My Claude Managed Agents session exists, but how do I actually tell it what to do? Python SDK.**

You send it an event. `client.beta.sessions.events.send` takes the session ID and an `events` list, and a plain instruction is an event of type `user.message` whose `content` is a list of blocks:

```python
client.beta.sessions.events.send(
    session_id=session.id,
    events=[
        {
            "type": "user.message",
            "content": [{"type": "text", "text": "Review the auth module"}],
        }
    ],
)
```

Your wording goes in the `text` field of a `text` block. Open the session's event stream before making this call, because the stream delivers only events that happen after it opens. If the job is a single checkable deliverable such as a report, start with a `user.define_outcome` event in place of the message.